Wei Ling builds release pipelines on GitHub Actions. She was told that GitHub Actions is already set up as a token issuer in her company's Anthropic organization, and she wants to know what such an entry looks like so she can find it.

She can call List Federation Issuers, the Claude API's beta organization endpoint `GET /v1/organizations/federation_issuers`. Its example response shows a federation issuer with these values:

```json
{
  "name": "github-actions",
  "issuer_url": "https://token.actions.githubusercontent.com",
  "type": "federation_issuer"
}
```

These are sample values, so Wei Ling compares them with the `name` and `issuer_url` of the entries in her own `data` array. If nothing matches, she checks further pages through `next_page` and retries with `include_archived=true`. The call requires an OAuth access token with the `org:admin` scope; Admin API keys are not accepted.